ScriptSense, Jumpcut's Claude-powered script analysis tool, had users at 200+ companies at the time of Anthropic's case study, and those users had saved 35,000+ hours of script reading. The case study also says that the higher quality of the script coverage generated with Claude enabled Jumpcut to close several key enterprise deals. One creative executive at a leading production company said, "ScriptSense gives me a superpower."